**Storing Claude responses that include a model handover**

You can save a response as it arrived, handover markers included, as long as the next request goes through a client that strips those markers. The markers are `fallback` blocks, and the component that strips them is the SDK's beta client-side refusal fallback middleware. If the same history is replayed from a client with no middleware, the blocks reach the Claude API intact, so that request requires a `server-side-fallback` beta.